**Q: I found an example that creates a Zoom Doc through `zoom-mcp`, so I figured that one server handles docs along with meetings in the Zoom plugin. Can I copy that approach?**

No, that pattern is out of date. In the Zoom plugin for Claude (`partner-built/zoom-plugin` in anthropics/knowledge-work-plugins), Zoom Docs now have their own MCP server, `zoom-docs-mcp`, and the plugin's tool reference warns against relying on older examples that route Docs creation through the main `zoom-mcp` server. The dedicated Docs server exposes two documented tools: `create_file_with_content`, which makes a Zoom Docs document from Markdown, and `get_file_content`, which retrieves one as Markdown. Some MCP clients display the first as `zoom-docs-mcp:create_file_with_content`.